**We signed a Business Associate Agreement with Anthropic. Does it extend to a workspace running Enterprise Frontier Safeguards?**

No. Enterprise Frontier Safeguards (EFS) is not covered under your Business Associate Agreement (BAA), and it is not a HIPAA-eligible service. Do not send protected health information (PHI) to any workspace that uses EFS.

This can surprise people, because EFS, which is in beta, provides Zero Data Retention for eligible organizations using Claude's most capable models and writes its encrypted Sealed Safety Data to a bucket that you own. Neither of those properties changes its HIPAA status or brings it under the BAA, so PHI has to stay out of EFS workspaces.